Some permissions look like leftovers. A developer at a museum audio-guide company, reading role policies with a customer who brings its own Amazon S3 bucket, finds comments saying Anthropic did not make certain calls.

These grants are deliberate. For Enterprise Frontier Safeguards (EFS) on Claude Platform, the Terraform setup file defines a verify role for "Test setup" and later checks. Five statements in its `anthropic-verify` policy cover calls Anthropic did not make when the file was written, granted so that a later use needs no update:

- `ReadInventoryManifests`: read `manifest.json` and `manifest.checksum` files of inventory reports.
- `ListInventoryReports`: list `inventory/*` and `safeguards-data/inventory/*`.
- `ReadBucketTags`: `s3:GetBucketTagging`.
- `ReadIntelligentTieringConfiguration`: `s3:GetIntelligentTieringConfiguration`.
- `DescribeBucketKey`: `kms:DescribeKey` on the bucket's key.

The published Terraform copy is meant for reading. The customer applies only what the **Connect storage** dialog box provides.